**My middleware needs to recognize throttling from Claude Managed Agents. What does that response look like?**

Match on HTTP status `429` and an inner `error.type` of `rate_limit_error`. Managed Agents (beta, header `anthropic-beta: managed-agents-2026-04-01`) reports an exceeded rate limit in the standard Anthropic API error envelope, a JSON body with `type`, `error` and `request_id`:

```json
{
  "type": "error",
  "error": {
    "type": "rate_limit_error",
    "message": "..."
  },
  "request_id": "req_011CRv1W3XQ8XpFikNYG7RnE"
}
```

The wait time isn't something to parse out of the message text. It arrives in the `retry-after` response header, which gives the number of seconds to wait before sending the request again. Keep this case apart from `529` `overloaded_error`, which means the service is temporarily overloaded and should be retried with backoff.